A communications officer works on an agency Mac and wants Claude to check her calendar before she schedules a press briefing. When she signs in with her Microsoft work account, the attempt ends with `AADSTS900971`, and she forwards the code to the tenant administrator.

This Entra error appears on macOS at sign-in to the Microsoft 365 connector in Claude Desktop, part of Claude for Government. It means that no redirect URI is registered for macOS brokered sign-in, the path that uses the operating system's account picker instead of a browser.

The repair happens on the Microsoft Entra app registration. The administrator adds this redirect URI under the **Mobile and desktop applications** platform:

```
msauth.com.anthropic.claudefordesktop://auth
```